Follow-up prompts let a user extend a visualization suite, meaning the set of dashboards and slides that Claude has already built, by continuing the same conversation in the Claude app. One such prompt asks for an additional analysis sheet showing how satisfaction and completion rates vary by participant age group and zip code. Another asks for a deep-dive PowerPoint on a single program, such as Mental Health First Aid, covering its quarterly trends and participant testimonial themes.